List Workspaces For Service Account, the beta Claude API endpoint at `GET /v1/organizations/service_accounts/{service_account_id}/workspaces`, returns workspace memberships only while the service account is active. If the service account has been archived and the request carries no `page` cursor (the query parameter used for pagination), the response is an empty list. A request that does carry a cursor behaves differently after archiving, because the cursor stops matching and a 400 invalid-request error is returned.